Response file validation in Enterprise Frontier Safeguards (beta) is silent: Anthropic sends no message when the file reporting your findings on a Safety Case is invalid. Your team has to compare the file with the validity rules itself, such as the required fields and the matching `rvc_` ID. The first valid response that Anthropic reads is the one that counts, and it can't be changed afterward. Up to that moment, you are free to replace the file.